**Worked example: planning a backfill on the Claude API**

A team needs to summarize a large archive of old documents with Claude. Every request shares the same long instructions, which are stored with prompt caching so that later requests can read them from cache. Nobody is waiting on the results.

A backfill like this belongs with evaluation runs and scheduled jobs as unattended work. For that kind of work, batch processing ranks second among the free cost levers, meaning those that reduce spend without reducing output quality, with prompt caching ranked first. The team decides to use both.

Batch processing takes 50% off every token in the request. Cache reads and cache writes are included, so the batch discount applies on top of the caching discount. A given mix of tokens that would bill $200 synchronously therefore bills $100 in a batch. The mix itself may shift, however, because cache hits inside a concurrent batch are best-effort and not guaranteed. The team treats $100 as an estimate.

One engineer suggests running the job in Managed Agents sessions. That would give up the discount, since batch processing is not available for Managed Agents sessions.

Another part of the backfill uses a tool loop to look up related documents, and the team considers pre-fetching those inputs to make a single batchable request. Anthropic's cookbook example ran such a flattened request at roughly half the interactive cost, but flattening changes how the model reasons, and that run held its pass rate less firmly. The team tests it on their evaluation first.